Settlement authority, appetite, materiality thresholds, reserve/disclosure triggers, insurance profile and a severity-likelihood matrix make up risk calibration. Frequent adversaries, dispute patterns, company, geographies, regulated status, outside counsel bench and internal stakeholders make up the landscape. Escalation norms, privilege conventions, outside counsel directive style, reserve memo format and board/audit committee memo format make up house style. Together these three pillars form the house practice profile, which the cold-start interview writes in `litigation-legal`, Anthropic's Litigation Counsel Plugin.